Signed in and staring at the sidebar, a developer of a comic-book cataloging agent is looking for the conversation he began earlier from his terminal. He also hopes to nudge the agent without switching windows.

The console on a self-hosted Claude Managed Agents server does both. He selects **Sessions** in the sidebar and then picks the session. Its page updates as the agent works, and he can send the agent a message from that same page. The console can create agents and start sessions too.

Single sign-on is required to use the console. On the Docker Compose development stack, he gets in with the release's mock sign-in provider: he opens `http://127.0.0.1:8400/` on the same machine, clicks **Continue with SSO**, and selects **alice**, the demo administrator. Because that provider gives an administrator's token to anyone who reaches it, he uses throwaway data only.